For private, one-on-one help with research, writing or analysis, a Slack user can send a direct message to @Claude. That is one of three entry points Anthropic listed on October 1, 2025. The other two are the AI assistant panel and thread participation. Together, direct messages, the panel and threads make up the three ways to use Claude in Slack, the integration that adds Claude to a Slack workspace.